Mentions in ChatGPT, Gemini and Perplexity appear on one Claude marketplace listing alongside Business Profile and Maps rank grids. That listing also names site audits, keywords, backlinks, competitors, rank tracking and content briefs as part of what its plugin covers. The plugin advertised with this range of SEO (search engine optimization) and AI search topics is Seo Pop.